A rate of $5 / $25 USD per million tokens (MTok) applied to two consecutive Opus models on Claude Platform. Claude Opus 4.6 carried that price first, and its successor kept it with no change. The successor, aimed at complex reasoning and agentic coding and ranked by Anthropic as its most capable model on release day, April 16, 2026, was Claude Opus 4.7.